**Q: Is an MCP tunnel connect token in Claude Enterprise a set-and-forget credential? I'm deciding what goes in our ops calendar.**

A: It isn't, so give it a calendar entry. The tunnel client, which runs inside your tunnel stack, reads the connect token at startup. When that token expires, the client disconnects soon afterward. Each time an Owner hands you a new token, write down its expiry date right away, and then switch every install that uses the old token over to the new one. Since the token is read at startup, each switching method brings up fresh clients: new pods on Helm, or a second tunnel client on Docker Compose.